**What remains after `relay authenticated` appears**

Seeing `relay authenticated` in the tunnel client's log confirms that Anthropic accepted the connect token, but verification of a forward proxy setup has one more step. For a Claude Enterprise MCP tunnel whose outbound connections go through your network's HTTP forward proxy, whether deployed by Helm or by Docker Compose, finish by exercising the tunnel itself. The final check is testing the tunnel with a tool call.